Brex, a financial platform that combines global corporate cards, spend management, banking and travel, works closely with Anthropic and Amazon Web Services (AWS) to expand the spend management capabilities it has built on Claude. Anthropic's customer case study on Brex reports this collaboration and describes the company's vision as extending beyond simple automation. What Brex wants, according to that case study, is a new paradigm in which AI guides finance operations.